Students who are following a commercial prep course and only want gaps filled get a lighter daily schedule from the claude-for-legal `/law-student:study-plan` skill. Layered on top of the course calendar, which is left intact, are more MBE drills in weak subjects, focused essay practice and flashcard loops on topics being missed, with no repeat of what the course covers. A `confidence_flags` entry records the assumption: "Supplement mode — this plan assumes you're on track with [prep course] for primary coverage. If you fall behind on the prep course, tell me and we'll re-plan." Anthropic's skill names this option supplement mode.